**How do I get my Claude Design prototype in front of my team? Can I just invite anyone with an email address?**

Use Share. A design made in Claude Design is saved under Artifacts, and nobody else can open it until you share it. In Share you decide who may open the design and which level of access they get: view, comment or edit.

Anyone you invite must have a Claude account, so having an email address alone is not enough. On Team and Enterprise plans, an owner of your organization also decides whether sharing outside the organization is allowed. When a reviewer can't open the link, Export gives you a file to send instead. Sharing options vary by plan, and the Help Center article "Share artifacts" lists them.